A web developer wants his agent to visit pages and has finished installing the Python packages. He asks what else must be downloaded and whether a quicker setup exists.

The `browser` tool of the computer-use-best-practices quickstart, in Anthropic's anthropics/claude-quickstarts repository, needs a headless Chromium. It is a one-time download of about 150 MB:

```bash
python -m playwright install chromium
```

The README also gives a faster setup with uv, which takes two commands:

```bash
uv sync
uv run playwright install chromium
```

The rest of the README shows plain `python ...` commands. With uv installed, the developer can prefix any of them with `uv run` instead of activating the virtual environment.